**Q: Someone flipped our computer use policy from the deny list to the allow list. Did that wipe the deny list, and how is it logged?**

Nothing was wiped, because changing which app list applies to computer use keeps both lists. The Compliance API activity feed (`GET /v1/compliance/activities`) records the organization's choice as the update type `claude_computer_use_app_list_mode` (`ClaudeComputerUseAppListMode`). Its values are `"allowed_apps"`, `"denied_apps"` and `"unspecified"`. Your change would look like this:

```json
{
  "type": "claude_computer_use_app_list_mode",
  "current_value": "allowed_apps",
  "previous_value": "denied_apps"
}
```

The `current_value` is the saved choice after the change and is always set. A null `previous_value` means that no choice had been saved or that it could not be read.